Marta runs a Python script that has Claude review supplier contracts for a small furniture importer. One morning it stops halfway with an error that seems to be about broken JSON:

```text
Failed to decode JSON: JSON message exceeded maximum buffer size of 1048576 bytes...
```

She spends an hour checking her own JSON files, but they aren't the cause. This is `CLIJSONDecodeError` from the Python Agent SDK. The SDK launches the Claude Code CLI as a subprocess and receives messages from it. When a single message from Claude Code is longer than the `max_buffer_size` option, the SDK raises this error.

The option defaults to 1,048,576 characters. The error text says "bytes", but the limit is counted in characters. Marta's fix is to pass a larger `max_buffer_size` in `ClaudeAgentOptions`.